The kind of thinking an agent gets in Claude's Managed Agents follows from its model's generation. With a Claude 4.5 model, the service applies manual thinking under a fixed token budget. Moving the agent to any newer model removes that manual budget, because Managed Agents then relies on adaptive thinking. In neither case does the developer set `budget_tokens`; the control that Managed Agents offers is effort.